**NORMAL mode movement keys in Claude Code's vim editor mode**

These keys move the cursor in NORMAL mode when vim editor mode is enabled in Claude Code:

| Key | Movement |
| :- | :- |
| `h`/`j`/`k`/`l` | Left, down, up, right |
| `Space` | Right |
| `w` | Next word |
| `e` | End of word |
| `b` | Previous word |
| `0` | Beginning of line |
| `$` | End of line |
| `^` | First non-blank character |
| `gg` | Beginning of input |
| `G` | Beginning of last line |